**Q: I've organized club tennis weekends for years, and some years I just want a blank sheet to pin up and write on, while other years I want the schedule already on it. My understanding is that Claude's Tournament Bracket Maker plugin handles both. Have I got that right?**

You have. A bracket from the Tournament Bracket Maker plugin for Claude can be left empty so that you fill it in by hand after printing. It can also come with details included: byes (places where an entrant goes through a round without playing), times, courts and the results so far. The marketplace listing puts it this way: "Empty to fill in by hand, or with byes, times, courts and the results so far."